# Two kinds of keys that a database restore touches

Restoring a database backup in self-hosted Claude Managed Agents affects two separate kinds of keys, and each kind is repaired at a different moment.

## The encryption key: fix it before the server starts

The server reads its encryption key from its Secret or `.env`. A rotation since the backup means that both the old and the new key must be present:

| Variable | Value |
|---|---|
| `CMA_STORE__CREDENTIALS_ENCRYPTION_KEY` | The newest key |
| `CMA_STORE__CREDENTIALS_ENCRYPTION_KEYS_RETIRING` | The key that the server had when the backup was taken |

This two-key setup applies only if the key was rotated after the backup.

## Environment keys: fix them once the server runs

Workers authenticate with environment keys, and a restore puts those keys back as the backup recorded them. The effect goes in both directions: a key revoked later is valid again, and a key created later no longer exists. The `cma-server-admin` tool corrects this through `list-keys`, `revoke-key`, and `mint-key`.

All three subcommands run from the top directory of the old release's archive and have the same shape. The API key arrives on a pipe from `echo "$ANTHROPIC_API_KEY"` together with `-key-file -`, `-base-url http://127.0.0.1:8400` identifies the server, and `-env` takes an environment ID that begins with `env_`.

For example, workers that you run yourself need a fresh key if the one that you created for them has gone missing:

```bash
echo "$ANTHROPIC_API_KEY" | ./cma-server-admin mint-key \
  -base-url http://127.0.0.1:8400 -env env_01595EKxaaTTGwwY3kyXdtbs -key-file -
```

Replace the example ID with the ID of the environment that those workers serve.